**`isSupportHDVideo()` and `getVideoMaxQuality()`**

`stream.isSupportHDVideo()` and `stream.getVideoMaxQuality()` report HD capability in the Zoom Video SDK for Web. The first tells whether 720p is supported. The second returns a value of the VideoQuality enum, in which 0=90P, 1=180P, 2=360P, 3=720P and 4=1080P. The Zoom plugin for Claude says always to check whether HD is supported before enabling it.

```javascript
const stream = client.getMediaStream();

const hdSupported = stream.isSupportHDVideo();
const maxQuality = stream.getVideoMaxQuality();
// 0=90P, 1=180P, 2=360P, 3=720P, 4=1080P
```